Mariana is halfway through a refactor with Claude Code in her terminal. She approved each early change by hand, and now that the work is routine she wants fewer interruptions. Her plan is to quit and start over with different settings.

She doesn't have to restart. What she wants to change is the permission mode, the Claude Code setting that determines which actions Claude can take in a session without asking her first. A running session's permission mode can be changed at any time. In the CLI, she presses Shift+Tab to switch. Her teammate who works in VS Code uses the mode indicator there, and a colleague on Desktop uses the mode selector. Each mode trades convenience against oversight differently, so Mariana can loosen the mode for repetitive work and tighten it again when the task gets delicate.